# Briefing note: what stays, runs, and is visible after the Claude Science app closes

This note is for Team and Enterprise members and admins whose organization hasn't started using Claude Science (beta) in Claude.

**Saved work stays put.** The end of the standalone Claude Science app leaves projects where they were, though the app can't be used to reach them. Using Claude Science again takes two things: availability for the organization, and an admin turning it on. Admins can check at **Organization settings > Claude Science**, and those waiting for access are notified by email.

**Modal jobs continue.** A Modal job started from the app goes on running and billing after access ends. Unless Claude wrote its results to a Modal Volume, they can be lost.

**Adding work may be possible early.** While an organization waits for access, members may be able to add app work to Claude if **Allow members to add previous Claude Science app work** is on. Where the organization's data and compliance configuration isn't supported yet, an Owner or Primary Owner can turn that setting on in **Organization settings > Claude Science** if it's offered. With custom roles, **Add previous Claude Science app work** in **Organization settings > Roles** has to be on as well. When the setting is unavailable or stays off, members should keep their own copies of the chats and files they need. Members of organizations with HIPAA compliance enabled can't add work after March 31, 2027.

**Added projects belong in the organization's account.** They stay private to the member who added them until shared, but the organization may be able to access them, such as through data exports.